**Inspecting half-written output without resending it**

A developer may want to look at what Claude had written of a block when `max_tokens` or the server timeout cut it short. With the Resumable Messages beta enabled, the response reports that block from its start in a list of its own, typed as `incomplete_` followed by the block type. That list is `incomplete_content`, and it has no items if the response ended between blocks. Looking is its only purpose: a resuming request doesn't need it, and putting its items into `messages` is a mistake.